**Writing a `tool_removal` message**

`tool_removal` withdraws a tool during a conversation under the Claude API's mid-conversation tool changes beta. The block identifies the tool with a `tool_reference` and travels in a system message appended to `messages[]`. This Python dictionary removes `get_weather`:

```python
{"role": "system", "content": [
    {"type": "tool_removal", "tool": {"type": "tool_reference", "name": "get_weather"}},
]}
```

Only two positions are allowed for it: immediately before an assistant message, or last in `messages`. Send the beta header `inline-tools-2026-09-15` or `mid-conversation-tool-changes-2026-07-01`, on a supported model (not Claude Sonnet 5).